**If my `Stop` prompt hook in Claude Code checks a condition that can never be met, does Claude just get sent back to work every time?**

There is an exit for that case. Normally, when a prompt hook (`type: "prompt"`) on `Stop` or `SubagentStop` returns `ok: false`, Claude Code feeds the reason back to Claude and the turn continues. The evaluating model can add `impossible: true` when it judges that the condition can never be satisfied:

```json
{
  "ok": false,
  "reason": "Explanation for the decision",
  "impossible": true
}
```

With that response, Claude Code allows the stop and the turn ends instead of passing the reason back. The field is optional and narrow in scope: agent hooks (`type: "agent"`) ignore `impossible`, and so do all events other than `Stop` and `SubagentStop`.